Which command clears a project's local Claude Code data depends on the version you have installed, and v2.1.288 is the dividing line. On that version or a later one, you run `claude purge` to delete the project's transcripts, auto memory, and related state. On any version released before v2.1.288, the command had a longer name: `claude project purge`.